A portfolio manager has been asked whether her fund should put money into a sector she has never covered. She doesn't yet know who the main players are, how they make money or where the market is heading.

Researching companies and industries is a stated capability of Rogo, a finance research platform powered by Claude and offered on the Claude Marketplace. Its listing says Rogo analyzes markets, competitive landscapes, business models and key trends, and that the purpose is to support investment and advisory work. Each of her gaps has a match there. Competitive landscapes speak to who the players are, business models to how they earn revenue, and markets and key trends to the direction of the sector. Her question is an investment one, which is one of the two kinds of work the listing names.